**Q: I assumed the effort level is locked in once a Claude conversation has a cached prompt, since changing it would cost me the cache. True?**

There's a cache-safe way to change it. For background, effort is the Claude Platform setting that controls how many tokens Claude spends on a response; you trade thoroughness against token efficiency. The prompt cache is the stored prompt prefix that later requests reuse to save time and cost.

Per-message effort lets you switch levels for the later turns of a conversation. You set it with a per-message `output_config`, and the prompt cache is kept. A code review session, for example, could favor thoroughness during the analysis and then move toward token efficiency for short follow-up questions, all in the same cached conversation.